**Didn't Team organizations get the January deadline for Claude Science?**

*I administer a Team plan for our lab. I assumed that business plans kept the Claude Science desktop app until January 2027 and that the December date was only for individual subscribers. Was I wrong?*

Yes, that assumption was mistaken. For Team plan organizations, access to the Claude Science desktop app ended on December 16, 2026, which was the same day it ended for Pro, Max and Ultra plans. The later date of January 8, 2027 was for Enterprise plans only.

Claude Science is now in Claude. Your members' saved work from the desktop app won't be deleted, but nothing carries over automatically, so it needs to be added to Claude at claude.ai/move-claude-science.